**Read and write pairs among Zoom's classic admin scopes: a comparison**

Many of Zoom's classic OAuth scopes (named permissions, each associated with a set of APIs) come in pairs, one ending in `:read:admin` and one in `:write:admin`. Four pairs from the reference in the Zoom plugin for Claude (`partner-built/zoom-plugin`, anthropics/knowledge-work-plugins) show how the APIs divide. The first pair belongs to the Conference Room Connector (CRC), and the other three to Zoom Contact Center.

| Subject | Read scope | Write scope |
|---|---|---|
| Managed Cisco and Polycom rooms | `crc_rooms:read:admin` | `crc_rooms:write:admin` |
| User templates | `contact_center_user_template:read:admin` | `contact_center_user_template:write:admin` |
| Asset library | `contact_center_asset_library:read:admin` | `contact_center_asset_library:write:admin` |
| Address books | `contact_center_contact:read:admin` | `contact_center_contact:write:admin` |

The user template pair is the smallest. Its read scope lists only Get a user template, and its write scope lists create, update and delete.

Rooms involve two objects, managed rooms and room templates. The read scope offers a Get and a List API for each, and the write scope offers create, update and delete for each.

The asset library also has two objects, assets and asset categories, which the read scope gets and lists. Its write scope goes beyond creating, updating and deleting them: Duplicate an asset and Delete asset items are on its list too.

Address books span four objects, which are books, units, contacts and custom fields. The read scope, "View address book information", gets and lists them. The write scope, "Update address book information", creates, updates and deletes all four.

In each of these four pairs, the Get and List APIs appear under the read scope and are absent from the write scope's list.